**What do I pass to Claude Code's validator to check my plugin marketplace? I have a draft called `catalog.json`.**

Run `claude plugin validate <path>`, where the path is either the marketplace root or the marketplace file itself. The root is the directory that contains `.claude-plugin/`, and the file normally sits at `.claude-plugin/marketplace.json` inside it.

Rename your draft before checking it. The file has to be named `marketplace.json` to be validated as a marketplace rather than as a plugin manifest, so `catalog.json` won't get the marketplace checks. Running the validator is also how you catch misspelled keys: Claude Code ignores unknown keys when loading, while `claude plugin validate` reports each as a warning.